**`/model` and pinned models in Claude Code**

The `/model` command selects the model in Claude Code. Version 2.1.117 (April 22, 2026) improved it so that a selection persisted across restarts even when the project pins a different model. That release also made the startup header show when the active model comes from a pin, whether a project pin or a managed-settings pin.